**The MCP Inspector load scenario file**

A scenario file, passed to the MCP Inspector with `--load-scenario`, is either a JSON object with a `steps` array or a bare array of steps. Every step names a `method` and what it calls: `tool`, `uri` or `prompt`. The optional keys are `args` (for tools and prompts), `meta` (the request's `_meta`), `weight` (a positive number, default `1`) and `name`.

```json
{
  "steps": [
    { "name": "search", "method": "tools/call", "tool": "search", "args": { "query": "mcp" }, "weight": 7 },
    { "method": "resources/read", "uri": "docs://readme", "weight": 2 }
  ]
}
```